**Which RAG pipeline reached an MRR of 0.8650**

A Mean Reciprocal Rank (MRR) of 0.8650, with recall at 0.6933 and precision at 0.4367, was the final set of averages over 100 retrieval questions for the summary-indexing-plus-re-ranking pipeline. Anthropic's Claude Cookbook guide on retrieval augmented generation (RAG), dated July 2, 2024, calls that pipeline Level 3. The figures belong to one recorded run, in which Claude 3 Haiku generated the answers and Claude 3.5 Sonnet judged them. Anyone repeating the evaluation with newer models should expect other numbers.